A plant manager is uneasy about letting software compare two casting designs. If it names a winner, has the plant just chosen a design, and has something changed in the ERP?

The answer to both is no. The trade-study-report skill in the Claude for Manufacturing plugin states its approval gate this way: "This skill recommends; it does not decide." The decision memo that Claude produces is a draft, which an engineer reviews, signs and defends in the design review. Nothing in it commits the plant to a design choice, and nothing is written back to any system of record.

The skill compares this to two other skills in the plugin: `customer-inquiry-intake` recommends a bid, and `root-cause-capa` ranks candidate causes without concluding.